Get Federation Rule, the beta Claude API endpoint that retrieves a federation rule by ID, has an example response that includes these top-level fields among others, most with placeholder values:

```json
{
  "id": "fdrl_01SDCCSbTxrXDpWc1phhtcfK",
  "name": "prod-deploy-pipeline",
  "description": "description",
  "issuer_id": "issuer_id",
  "issuer_name": "issuer_name",
  "oauth_scope": "oauth_scope",
  "token_lifetime_seconds": 0,
  "attributes": {"foo": "string"},
  "applies_to_all_workspaces": true,
  "workspace_id": "workspace_id",
  "workspace_ids": ["string"]
}
```

A federation rule binds an external OIDC identity to Anthropic. Of the three workspace fields, `workspace_id` is the legacy binding.